What kind of traffic does the phrase "Standard API calls for generating Claude responses" describe? It defines the reach of one data handling status on Claude Platform, namely eligibility for zero data retention (ZDR). That eligibility is conditional, since models classed as Covered Models face restrictions under it. The feature to which both the phrase and the condition are attached is the Messages API, whose applicable endpoint is `/v1/messages` and whose purpose is direct model prompting.